**Oops, I typo'd the variable name as `NOTON_API_KEY` when creating the credential. Is there a rename?**

There is no rename. In a Claude Managed Agents (beta) vault, `secret_name` is one of four immutable keys, along with `mcp_server_url`, `token_endpoint` and `client_id`. To change any of them, archive the credential and create a new one. Archiving purges the secret and frees the key for a replacement, so have the secret value ready: you must supply it again, and the vault never returns it on read. The corrected credential looks like this:

```json
{
  "display_name": "Notion API key for sandbox",
  "auth": {
    "type": "environment_variable",
    "secret_name": "NOTION_API_KEY",
    "secret_value": "ntn_your-secret-here",
    "networking": { "type": "limited", "allowed_hosts": ["api.notion.com"] }
  }
}
```